The "Absent is not zero" file in Anthropic's Small Business plugin covers the general mistake of reading missing data as a fact about the business, and it leaves the detail with the connector it belongs to. It points to two files. `quickbooks-report-traps.md` covers summary objects that contradict their own rows. `gmail-inbox-traps.md` covers label queries, machine noise and credentials.